Suppose staff want to ask Claude "Find a room for six people tomorrow at 2 p.m." and have it book through the company's internal room booking API. Something has to carry that request to the API, and there are three candidates. The company could build an app with the Claude API that calls the booking API directly, let Claude Code run a command line tool (CLI) for the system, or put an MCP (Model Context Protocol) server in front of it.